**Web fetch tool: ZDR eligible, not HIPAA eligible**

The web fetch tool on the Claude API is marked "Yes" for zero data retention (ZDR) and "No" for HIPAA, and the HIPAA Implementation Guide marks it as not covered. It shows that ZDR eligibility differs from coverage under a Business Associate Agreement (BAA). A ZDR arrangement doesn't block such a feature, so a successful request proves nothing about coverage. Check the guide, not only the feature eligibility tables, before sending protected health information (PHI) through a feature.